**Our pipeline applies on every merge. Will `terraform plan -refresh-only` still tell me if an admin turns on a federation rule in a different workspace?**

Only until the next merge triggers an apply. With the Anthropic Terraform provider, `terraform plan -refresh-only` shows a federation rule that someone enabled in another workspace, provided that no `terraform apply` has run since the change. Suppose an admin enables the rule on Monday morning and your pipeline applies at noon. A refresh-only plan at eleven shows the change, while one on Monday evening doesn't. Run the command on a schedule, alongside the plain `terraform plan`, and expect frequent applies to narrow the window in which it reports this change.